**How do you pass the prompt to `ant messages create` on Amazon Bedrock, and what signs the request?**

The prompt goes in `--message`, alongside `--model` and `--max-tokens`. This command sends one user message to Claude Opus 5.6 with the latest `ant` CLI:

```bash
ANTHROPIC_BEDROCK_REGION=us-west-2 ant messages create \
  --model global.anthropic.claude-opus-5-6 \
  --max-tokens 1024 \
  --message '{role: user, content: "Hello, world"}'
```

For signing, `ant` takes credentials from the default AWS credential chain, unless `AWS_BEARER_TOKEN_BEDROCK` is set. Leave `ANTHROPIC_API_KEY`, `ANTHROPIC_AUTH_TOKEN`, `ant` profiles, Workload Identity Federation variables and other cloud platforms' settings unset, because they outrank the region. Claude Opus 5.6 is a Covered Model, so meet its data retention requirement before calling it.